Rashid is building a parser for the key records his company pulls about its Claude organization. He copied the logic he wrote for the creator field and pointed it at a second user-related field, and now the identifier comes out empty.

The records come from Retrieve API Key, the Admin API endpoint `GET /v1/organizations/api_keys/{api_key_id}` from Anthropic, which requires an Admin API key. In its example `APIKey` object, the `principal` field is an object with its own shape:

```json
{
  "principal": {
    "type": "user_actor",
    "user_id": "user_01WxYzAbCdEfGhJkMnPqRsTu"
  }
}
```

The identifier in this example sits under `user_id`, and the `type` is `user_actor`. The example's `created_by` object uses different names: `id` for the identifier and `user` as its `type`. Rashid fixes his parser to read `principal.user_id` when handling a `principal` shaped like this one.